A recruiting product runs résumé-screening work as Claude Managed Agents sessions and also calls the Messages API for a chat feature. The developer's capacity plan tracks only how many session requests go out each minute, and assumes that what happens inside sessions can't affect the chat.

Two sets of limits apply. Managed Agents (beta) endpoints have per-organization limits in requests per minute (RPM), and these are separate from the Messages API token limits. Model inference inside a session, however, still draws from the organization's standard ITPM and OTPM limits, its input and output tokens per minute.

The plan therefore needs two budgets. One counts HTTP requests to Managed Agents endpoints against the RPM limits, such as 300 per minute for create operations on Agents, Sessions and Vaults. The other counts tokens, adding the inference done inside sessions to the organization's standard token usage.